Shortening a long Claude Fable 5.2 conversation by deleting or rewriting old messages in your own code is risky. A change ahead of a thinking block fails the API's prefix check and returns a 400 error. Two beta features help the history stay append-only. Mid-conversation tool changes cover adding and removing tools. The other swaps older turns for a summary at a time you choose: compaction on demand, enabled by the `compact-2026-09-04` beta header.